**Tidy screens versus source links**

The designer of a language-learning app wants to strip references from the reading screen, where learners see Claude's explanation of a foreign news story exactly as the API returned it. The story was retrieved with the web fetch tool, which lets Claude read webpages and PDFs.

For web fetch outputs shown directly to end users, citations to the original source should be included, so the references stay on that screen. They first have to be requested, because web fetch citations are disabled by default:

```json
{"type": "web_fetch_20250910", "name": "web_fetch", "citations": {"enabled": true}}
```

The app also has a vocabulary deck that blends Claude's output with the company's own example sentences. When outputs are modified before display, whether reprocessed or combined with the developer's material, citations should be displayed as appropriate based on consultation with the developer's legal team.